**`omitOfflineAccess` in `inferenceVertexWorkforceOidc`**

`omitOfflineAccess` is a boolean attribute of `inferenceVertexWorkforceOidc`, used for Workforce Identity sign-in in Claude Desktop on 3P with Google Cloud's Agent Platform (formerly Vertex AI). The app normally requests the `offline_access` scope so that the identity provider returns a refresh token for silent renewal. Turn `omitOfflineAccess` on only if your provider rejects `offline_access` on this client. The cost is that users then sign in again each time the token expires.